# Triage script: four questions before an MCP tunnel repair starts

An on-call lead for a Claude Enterprise MCP tunnel can ask these questions in order when someone proposes a setup repair.

**1. What sent you here?** Rerunning setup and revoking a certificate authority (CA) are repair actions. If no documented step or fix called for one, stop. When the repair involves the tunnel's page, an Owner opens it, and either the Owner or the Primary Owner role counts. The path in claude.ai is Organization settings > Tunnels, at https://claude.ai/admin-settings/tunnels.

**2. What does the tunnel's page show?** A **Beta** badge, a **Beta token** or a missing **Connect tokens** section marks a research preview tunnel. For such a tunnel, the setup repairs apply only on release 3.0.0 or later. On anything earlier, follow the upgrade from research preview or contact your Anthropic account team.

**3. What is the install called?** The repair commands are written for the name `mcp-tunnel`. An install with another name substitutes its own in every step and command, and that includes commands on linked pages. Two more defaults hold unless a step overrides them: Helm commands use `values.yaml`, and Docker Compose commands run in the install's deployment directory.

**4. Which tool deploys it?** Helm and Docker Compose have their own instructions. Argo CD and `kubectl apply`, Kustomize included, fall back to the Helm instructions wherever a step gives none for them. A `kubectl apply` install also has a fixed certificate option: it requires your own server certificate, and setup doesn't run with that option, so a request to rerun setup there has nothing to run.